A platform engineer named Tomasz is extending his cleanup script so that it switches off a workload identity federation rule for a retired workspace. His plan is to reuse the Admin API key that he already keeps in his secrets manager.

That key will not work for this call. The Claude API's beta Remove Federation Rule Workspace endpoint, `DELETE /v1/organizations/federation_rules/{federation_rule_id}/workspaces/{workspace_id}`, does not accept Admin API keys. It requires an OAuth access token carrying the `org:admin` scope.

Tomasz can get such a token in two ways. The first is to log in from the command line:

```bash
ant auth login --scope org:admin
```

The second is to obtain the token from a workload identity federation rule. Whichever he picks, the token goes into the request's `Authorization: Bearer` header in place of the Admin API key.